**Briefing: Curative's agents and protected health information**

*Subject.* Curative sells health insurance to employers and has built agents on Claude, including Gwen, which negotiates provider contracts. This briefing reflects what the company said in a claude.com article of November 10, 2026.

*Terms.* PHI is protected health information. A Business Associate Agreement (BAA) is the contract HIPAA requires before a vendor can handle PHI.

*Sequence.* Curative advises experimenting away from PHI first. Gwen was barred from it for a long time, which kept early mistakes in lower-risk settings. "We learned how to do it there and then transferred it over into PHI land," said CEO Fred Turner.

*Current controls.* Where the company's agents now touch PHI, back-end controls limit what enters a conversation, and agent activity is logged for audit. Logging is also the first part of Curative's general method for auditing hundreds of thousands of messages. The other two parts are a judge agent placed on every outbound message and sampling of the runs by Claude Code.

*Vendor contracts.* Curative said that signing BAAs has gotten easier. CTO Isaac Turner credited Anthropic in particular: "Anthropic especially has been very good about getting HIPAA-compliant versions of the latest services out very quickly." He added, "We've been able to onboard these new technologies very quickly despite it being regulated."

*Planned next step.* As of that date, Curative planned to bring agents to care navigation, extending the reach of the 130 people who guide and coach its members.